A regional sales manager has been asked to open up healthcare as a new market and doesn't yet have any named accounts. He needs a picture of the whole sector before choosing companies. Draup for Sales, a plugin in the Claude marketplace, answers questions about an industry as well as a single account. Its listing describes industry views of a vertical, meaning one industry sector. These views cover top priorities, IT spend, outsourcing vendors, top employers, and fast-growing or shrinking companies. He can ask about his vertical and get answers grounded in Draup's proprietary data: what the sector is focused on, what it spends on IT, which vendors take its outsourced work, who employs the most people, and which companies are expanding or contracting.